`anthropicaws.ClientConfig{}` is the config struct that Go code passes, after a context, to `anthropicaws.NewClient` when creating a client for Claude Platform on AWS (Claude access through AWS infrastructure, operated by Anthropic). The prefix `anthropicaws` is the import alias given to the SDK's `aws` path. Installation uses `go get github.com/anthropics/anthropic-sdk-go/v2`, without the `/aws` suffix that appears in the import.

```go
import anthropicaws "github.com/anthropics/anthropic-sdk-go/v2/aws"

anthropicaws.NewClient(ctx, anthropicaws.ClientConfig{})
```